An IT administrator who hands out software seats is trying to estimate how many employees will actually ask for an AI assistant when several competing options are already on offer. Canva's experience, as told in Anthropic's customer story about the design and collaboration company, is one data point. Canva gave employees AI tools from multiple vendors, and in that environment demand for Claude licenses quickly outpaced supply. Samantha Garrett, who heads Canva's internal AI Solutions team, said, "Claude has been an extremely popular choice over the last six months." She also recalled how far the demand went: "We had people begging for Claude accounts—literally." At Canva, the shortage appeared even though staff had other AI tools available to them.